`urls`, listed for each audience under `agent_identity` in a self-hosted Claude Managed Agents server's settings file, are URL prefixes that limit where the server sends an agent token, the JWT naming an agent.

```yaml
agent_identity:
  issuer: https://agents.example.com
  key_file: /run/cma-server/agent-identity/signing-key.pem
  direct:
    audiences:
      - audience: https://mcp-gateway.example.com
        urls:
          - https://mcp-gateway.example.com
```

The limit is important because whoever holds a token can act as the agent at its audience until it expires. Tokens should go only to MCP servers run by an operator you trust.